**Q: Our proxy script sends Microsoft Graph direct, and we never wrote rules for the other Microsoft hosts. After updating Claude Desktop, do we need to touch the script for the Microsoft 365 connector?**

You might. Claude Desktop v20.24353.0, released on 2027-01-05, changed the built-in Microsoft 365 connector for exactly this setup. Where the script named by the `egressProxyPacUrl` setting sends Microsoft Graph direct, the connector began following the script for its other hosts too.

Check what your script returns for Microsoft sign-in, SharePoint, and `*.svc.ms`. If it routes them to a proxy that can carry them, the release asked for no edit. If your proxy can't carry those hosts, change the script so that it returns `DIRECT` for them.